There is one chance to copy each token that an Owner creates for a Claude Enterprise MCP tunnel, since claude.ai shows it once. How long it then lasts depends on the type. The kind that lasts 1 day by default, or 7 days if that is selected under **Expires in**, is the setup token. The other kind has a lifetime picked by the Owner under the same label, an expiry date to write down for tracking, and the power to let any tunnel client using it receive any request for the tunnel. That is the connect token.